Legacy ZDR turns the acceptance of terms for Amazon Bedrock zero data retention (ZDR) into a change with wider reach. The condition is that the Anthropic organization you chose has Legacy ZDR and also serves end customers (your company's customers) on Claude Platform. In that case, accepting switches on ZDR on Claude Platform too, in every workspace without 30-day retention. Separate that traffic first, and let the admin accept the terms only afterward.